`--mcp-config` is the flag, added in Claude Code 0.2.75, for running one-off MCP (Model Context Protocol) servers:

```bash
claude --mcp-config <path-to-file>
```

Version 0.2.75 brought two input features as well. Files can be @-mentioned to add them directly to context, and image files can be dragged in or copied and pasted directly into the prompt.